Marta runs the online side of a garden furniture retailer, and her team already works in Claude every day. She wants to know whether a tool for studying how visitors experience the shop's website can be brought into Claude too.

The Claude marketplace on claude.com lists Contentsquare as a plugin. Its listing describes it as an "Experience analytics platform for digital businesses", which covers Marta's situation, since her shop does its selling online. The marketplace page has an "Add to Claude" link that opens in a new tab, and that is how she would connect it. According to the listing, the plugin is meant to help people understand what their users are doing and why, directly from Claude.